The report-builder skill from Anthropic's Small Business plugin singles out two questions as worth asking an owner almost every time. The first is which period each run covers: calendar month, trailing 30 days, or month-to-date. The second is whether a number like "labor percent" is measured against revenue or against total costs. According to the skill, getting these wrong produces a report that "looks right and is quietly wrong," an outcome it calls worse than asking.